To see which skills you have and turn one on, you can work in either claude.ai or the Claude desktop app. Skills are the task-specific directories of instructions, scripts, and resources that Claude loads, and they need Code execution and file creation to be on. The desktop route depends on the sidebar: choose Customize followed by Skills, or choose Plugins where that entry appears instead. In claude.ai, the address claude.ai/customize/skills/yours opens the list of your skills.